Seventy-two hours, counted from the date the email notice was sent, was all the time a potential winner had to supply the information Anthropic requested. A person who failed to respond in that window forfeited the prize, which Anthropic could then give to an alternate. An undeliverable notification or prize could likewise end in disqualification and a replacement winner. These claim terms governed the Claude 4 Invite Sweepstakes, the Claude.ai referral promotion of 2025.